**The single agent loop in Anthropic's design guidance**

Diane Sarkis's article for Anthropic, "Building agents: When to fold subagents into your main agent loop" (October 22, 2026), suggests a target design for teams that run an orchestrator with specialist agents. One model, with one context window, runs an open-ended tool loop. The harness, meaning the code around the model that runs its tool calls, sets the limits: turn and cost budgets, and write gates.

On each turn the model emits a batch of tool calls. The harness runs them in parallel and gives the raw results back to the same model, which chooses among another batch, a question to the user, or an answer. The loop ends when the model answers or hits a budget. A goal or verifier check can optionally run after the answer.

Planning happens inside the loop. The model writes its plan in context on the first turn and revises it as results arrive. Anthropic calls this the main change from the orchestrator-and-specialists setup, since the planner is also the executor and can alter the plan mid-turn.

A code step that rewrites the plan from a catalog of rules is therefore no longer needed. Ordering and domain procedure move into skills, which are instructions the agent loads fully only when needed. Hard limits such as validation and approval gates move into tools, as does anything that comes up mid-conversation, such as memory lookup.

Preconditions follow the same pattern. Anthropic advises limiting hard preconditions and placing the needed ones in tools: if Y needs X's output, Y's tool checks for it and returns an instruction the model can act on. For per-user permissions, each tool checks what the calling user may see or do and returns a plain refusal the model can read, so one loop serves users with different access.